The `/status` command in Claude Code shows which account a session is signed in with. Open a terminal, run `claude`, and enter `/status` at the prompt. When the session is signed in with a claude.ai account, the **Status** tab includes a `Login method` line and an `Organization` line. For a Claude Enterprise account, `Login method` reads `Claude Enterprise account` and `Organization` shows your organization. This check matters for the HIPAA configuration, a Claude Enterprise organization setting, which takes effect only when a developer signs in with a Claude Enterprise account and Claude Code connects directly to the Claude API.